The `ant profile` subcommands belong to `ant`, the command-line tool for Claude Platform. They inspect and edit profile state directly. A profile is the named record under which the CLI stores a sign-in, along with settings such as its organization and workspace. The subcommands include `ant profile list`, `ant profile get` and `ant profile set`:

```bash
ant profile list
ant profile get --profile other-ws
ant profile set workspace_id wrkspc_01... --profile other-ws
```

The first lists profiles, the second inspects `other-ws`, and the third changes one of its settings.